**Standing instructions and later additions**

System-level instruction reaches an agent in Claude Managed Agents (beta) by two routes. Instructions written when you define the agent form its top-level system prompt, and they live in the definition's `system` field (`system_` for Ruby, `System` for Go and C#). Guidance added during a session leaves that prompt in place and joins the session's system context as an extra turn with `role: "system"`. The server creates that turn when you send a `system.message` event, which only supported models accept.